**Writing Dockerfiles for four services. Need the install lines for Anthropic's client-side MCP helpers: Python, TypeScript, Go, C#.**

Three of the four take one command, and C# takes two. These helpers convert between Model Context Protocol (MCP) types and Claude API types for apps that manage their own MCP client connection.

Python, where the `mcp` extra requires Python 3.10 or later:

```bash
pip install "anthropic[mcp]"
```

TypeScript, which installs the Anthropic SDK and the MCP SDK together:

```bash
npm install @anthropic-ai/sdk @modelcontextprotocol/sdk
```

Go, where the helpers are the `mcp` subpackage of the Anthropic Go SDK:

```bash
go get github.com/anthropics/anthropic-sdk-go/v2/mcp
```

C#, where the first package holds the helpers and the second supplies the MCP client:

```bash
dotnet add package Anthropic.Mcp
dotnet add package ModelContextProtocol
```